Server-side fallback, the Claude API beta enabled with the `fallbacks` field, has a single trigger: a refusal from a safety classifier. It doesn't respond to capacity problems. A rate limit error or an overload error comes back to the caller without a switch to another model, and the caller retries it in the usual way.